**`AuthClient` support in the Anthropic TypeScript Vertex SDK**

The `AuthClient` interface became supported in version 0.12.0 of the Anthropic TypeScript Vertex SDK, released on 2025-07-03, with the aim of improving authentication flexibility. An earlier authentication feature in this TypeScript package for Google Vertex was support for overriding Google auth, which version 0.3.0 added on 2024-03-19.